The cost optimization checklist in the Claude Cookbook guide "Cost Optimization on the Claude API" has seven steps, in this order:

1. Preparation before optimizing
2. Prompt caching
3. Input token management
4. Agent-loop efficiency
5. Output token management
6. Batch API
7. Model selection and effort

Builders work through these levers one at a time to lower Claude API spend while keeping product quality.